**Any structured way to figure out which of my repetitive chores are worth automating with AI?**

Try the exercise "Mapping automation opportunities" from Claude Academy's AI Fluency for Small Businesses course. It exists to identify which repetitive tasks in a business are good candidates for AI automation, and it has three parts:

1. Audit your repetitive tasks, drawing on your past week of work.
2. Categorize them by AI-appropriateness: "AI can handle", "AI can assist, human decides" or "Human should handle".
3. Prioritize, by choosing one task to automate from the first two categories.

Reflection questions follow, such as which criteria decided each task's category and whether the consequences of errors influenced your sorting.